Claude Sonnet 3, requested as `claude-3-sonnet-20240229`, was deprecated on January 21, 2025 and retired on July 21, 2025 on Anthropic-operated platforms such as the Claude API. Those are the same dates as for Claude 2 and Claude 2.1. Its migration target differs from theirs, though. Anthropic recommends `claude-sonnet-5-5` for Claude Sonnet 3, while `claude-2.0` and `claude-2.1` map to `claude-opus-4-8`.